**Getting only the estimated total from the Claude Agent SDK**

Tracking tokens step by step is unnecessary for an application that wants a single cost estimate for a `query()` call. It can keep the most recent nonzero value of `total_cost_usd`, remembering that the number is computed locally and is not authoritative for billing.

```typescript
let total = 0;
// for each result message:
if (message.total_cost_usd) total = message.total_cost_usd;
```

That field arrives on the message that closes the agent loop, whose type is `SDKResultMessage` in the TypeScript Claude Agent SDK and `ResultMessage` in the Python one.